**Does `toolRunner.streaming()` in the Claude Java SDK filter out broken tool calls, or can bad input still reach my code?**

Bad input can still reach it, because the runner handles only one of two failure cases. `toolRunner.streaming()` is the streaming mode of the Claude Java SDK's tool runner: it yields one `StreamResponse` per turn and runs the tools for you. It treats damaged calls as follows:

- A tool call that the `max_tokens` limit cut off is skipped, so your tool isn't invoked.
- A tool call whose input is invalid JSON is run anyway.

Since the runner is the one invoking the tool, the place to validate is inside the tool. Have it confirm that the values it needs are present and usable before doing any work.